An IT administrator at a hospital foundation is asked to write a short inventory of what a fundraising add-on gives Claude before the team starts using it. The add-on is Fundraise Up for Organizations, a plugin in the Claude marketplace, and its listing shows its tools by name. There are 24 in all. Twenty-one have names that begin with `get_`, among them `get_campaign`, `get_donations` and `get_supporter`. The remaining three are search tools:

```
search_campaigns
search_designations
search_subaccounts
```

For her inventory, the administrator can record the split as 21 `get_` tools and three `search_` tools. Campaigns appear in both groups, as `get_campaign` and `search_campaigns`, while designations and subaccounts appear in tool names only in the search group.